**Get External Storage on Claude Platform on AWS (beta)**

On Claude Platform on AWS, Get External Storage retrieves one of the organization's storage buckets through a regional host. The curl request is signed with AWS SigV4 using AWS credentials and names a Workspace in the `anthropic-workspace-id` header. For storage whose `provider_config.type` is `aws`, the ID is the bucket ARN.

```bash
curl https://aws-external-anthropic.$AWS_REGION.api.aws/v1/organizations/external_storage/$EXTERNAL_STORAGE_ID \
    -H 'anthropic-version: 2026-10-21' \
    -H 'anthropic-beta: efs-2026-10-01' \
    --aws-sigv4 "aws:amz:$AWS_REGION:aws-external-anthropic" \
    --user "$AWS_ACCESS_KEY_ID:$AWS_SECRET_ACCESS_KEY" \
    -H "x-amz-security-token: $AWS_SESSION_TOKEN" \
    -H "anthropic-workspace-id: $ANTHROPIC_AWS_WORKSPACE_ID"
```